**Checklist before posting preserved-thinking results to a team ticket**

Use this list after testing a Claude API integration for preserved-thinking breaks, where edited history invalidates signed `thinking` blocks on models such as Claude Mythos 5.2 or Sonnet 5.5+. Two scripts produce results: `drop_block_probe.py` replays captured requests against the first-party API, and `prefix_diff.py` compares consecutive captured requests.

1. **Attach the probe's `--json` output only after searching it.** Look for part of your key or token. Once that search is clean, the file is safe to share. It lists file names, request ids, statuses, entries, headers, digests and token counts, with no message content.

2. **Leave `prefix_diff.py` output off the ticket.** Its attribution lines reproduce the changed content, as this one does:

   ```text
   messages[2] (user) content[1] (text) removed: {"text":"<reminder>Answer in one sentenc...
   ```

3. **Tell readers that the stored errors are reduced on purpose.** A 400 from the conversation check appears in the JSON as a reconstruction made of the block path, the fixed clause and the first-changed-message diagnostic, and the server line itself is never kept. Any other error keeps just its type and field path.

4. **Do not treat terminal text as equivalent to the JSON.** The full error still prints there, and API validation messages can echo request values, which is the reason the JSON trims them.

5. **Rotate any MCP token used during capture.** An MCP server's `authorization_token` is part of the request body and is sent in replays as the harness sent it, since the check also compares the connector's tools. Captures should have been made with a test-scoped token, which is rotated afterwards.